**Five messages in, five messages out**

Compare a five-message tool conversation before and after the Claude API processes it, and the count, roles and sequence match. The tool call (`tool_use`), its output (`tool_result`), the text and each cache breakpoint are unmoved. The sole difference is the missing thinking blocks, dropped because the latest user message wasn't a tool result. That selective removal is stripping, done by default on Claude Haiku 4.5, which keeps thinking only for the turn in progress. Where still served, Claude Sonnet 4, Claude Sonnet 4.5, Claude Opus 4 and Claude Opus 4.1 do likewise.